**`LegalSummaryIndexedDocuments`**

`LegalSummaryIndexedDocuments` is the Python class that implements Summary Indexed Documents, a form of retrieval-augmented generation (RAG), in the Claude Cookbook guide "Summarization with Claude" (published August 7, 2024). It works in four steps: `add_document` stores a document, `generate_summaries` summarizes each stored document, `rank_documents` scores those summaries against a query, and `extract_relevant_clauses` answers from the top-ranked document. The summary step belongs at ingestion time. Below, `client` is the Claude client and `document1` is a sublease text.

```python
lsid = LegalSummaryIndexedDocuments(client=client)
lsid.add_document("doc1", document1)
lsid.generate_summaries()
legal_query = "What contract is for the sublessor Apex Innovations, LLC?"
ranked_results = lsid.rank_documents(legal_query)
top_doc_id = ranked_results[0][0]
relevant_clauses = lsid.extract_relevant_clauses(top_doc_id, legal_query)
```